**Q: What's a CLAUDE.md file, and do I have to load it manually?**

A CLAUDE.md file is a markdown file that serves as project-level instructions for Claude Code. It supplies context and instructions specific to your project, and the Agent SDK reads it automatically when it runs in a directory. Anthropic's "The Founder's Playbook: Building an AI-Native Startup" describes these files as, functionally, persistent "memory" for your project. The guide recommends that founders save their architectural decisions in CLAUDE.md file(s) before building a minimum viable product, so that each session doesn't start from scratch.